**Checking or changing the Bash sandbox mode in Claude Code**

To see which sandbox option a project uses, look for the check mark among "Sandbox commands, with auto-allow", "Sandbox commands, with regular permissions" and "No sandbox". That list is on the Mode tab of the panel opened by `/sandbox`, next to the Overrides and Config tabs. Switching takes the arrow keys and Enter, starting with the down arrow to enter the list. A line like `✓ Sandbox enabled with regular bash permissions` confirms the change.